# Sticky routing in server-side fallback

Server-side fallback is a beta feature (`server-side-fallback-2026-07-01`) of the Claude API and Claude Models on Google Cloud (Anthropic managed). It retries a refused request on a different model. Sticky routing governs what happens to the conversation afterward: once a fallback model has answered, later requests for that conversation that set `fallbacks` are sent directly to it. The requested model is neither run nor billed, and the settings come from the fallback model's entry in `fallbacks`.

**Recognizing a conversation.** A request matches when it begins with the same `system`, `tools` and messages, and names the same model. Suppose a conversation requests `claude-fable-5` and `claude-opus-4-8` answered after a refusal. A follow-up that changes the system prompt, or names another model, doesn't match.

**Reach and lifetime.** The routing holds within one workspace. It lasts about 1 hour, counted from the most recent request that it served.

**What is kept.** The API records a hash of the conversation's start and the model's ID, and it doesn't store the content. Under zero data retention (ZDR), or with customer-managed encryption keys, it records nothing, which means those requests get no sticky routing.

**No guarantee.** The mechanism is best effort. The requested model can run again on any turn, so an application needs to handle an answer from either model.

**Spotting a sticky turn.** Such a response has no `fallback` content block. Its `usage.iterations` list has a `fallback_message` entry and nothing for the requested model. For streams, the route is chosen before the stream opens, so the `message_start` event already names the fallback model.